**I've got the Claude Code CLI installed, so I can start using the Slack plugin from knowledge-work-plugins right away without asking anyone, correct?**

Not quite. Having the Claude Code CLI (or Cursor IDE) installed meets only one of the two prerequisites for setting up the Slack MCP server that the plugin uses. You also need access to a Slack workspace where the administrator has approved MCP integration. The plugin's README lists this as a limitation: the workspace administrator must give that approval before you can use the feature.